Claude Sonnet 4.5 stood out in two ways in the Diode Computers evaluation of auto-generated circuit board reference designs, Anthropic reported on December 12, 2025. Compared to the other models tested, which were Claude Opus 4.1 and Claude Sonnet 4, it was more likely to pick up on small nuances in the documentation material. It was also better at following the conventions and semantics of Diode's toolchain.